**Q: Senior engineer here. If I hand an agent something hard like a security audit, I'm still expected to stay involved, correct?**

Correct. Anthropic's article on the key benefits of agentic coding names complex refactoring, performance optimization, and security audits as tasks that typically require senior expertise. It says these can be delegated to agents, meaning AI systems like Claude Code that execute development work autonomously, while the developer reviews and guides the approach. The article links this kind of delegation to the resilience of agentic systems: because they evaluate results and adjust strategy when a first approach fails, they can be applied to problems where the solution path isn't obvious.